**Making error logs point somewhere useful**

The on-call developer for a bike-share rebalancing agent wants alerts that say which part of a request went wrong, rather than dumping entire conversations into the log.

The Messages API supplies most of that. Async tool errors, such as those about the wait tool, arrive as a 400 `invalid_request_error`, returned before Claude is called. Most messages open with the path of the block or field at fault, counted from zero, so `messages.2.content.0` means the first block of the third message. The logger can read that prefix and print just that block, with a fallback for messages that carry no path. If the agent uses a message thread, handle one more case: a request that sends a result can fail with a 404 error, `thread_not_found`.